**Glossary of Reading Scaffolds in `k12-lesson-differentiation`**

Anthropic's `k12-lesson-differentiation` skill, included with Claude for Teachers, keeps all tiers on the same grade-level text and changes how below-level students access it. Its English language arts (ELA) reference accepts graphic organizers that are matched to the literacy task, along with several other supports. The entries below cover reading, analysis and vocabulary work.

**Annotation guide.** This is the primary scaffold for text analysis of author's craft or structure, where it is paired with the frame "The author does ______ to ______".

**Chunked reading.** Students read in chunks with guided annotation cues. The sample cue says: "As you read this paragraph, mark: the main idea (circle), one piece of evidence (underline), one word you don't know (?)"

**Main idea + evidence organizer.** Informational reading comprehension is matched with this organizer.

**Pre-taught vocabulary.** The support consists of 3–5 key terms, defined in student-friendly language, that stay available during reading and writing.

**Reduced evidence count.** A below-level student may be asked for fewer text-evidence examples, for instance 1 instead of 3. The allowance holds only while the task type is preserved, and it does not permit switching to a different task type.

**Story map.** Narrative reading comprehension uses this organizer, which covers character, problem, event sequence and resolution.

**T-chart or Venn.** Either one, with labeled categories, serves compare/contrast tasks about texts or characters.

**Word map.** Vocabulary-in-context tasks use this organizer, whose four parts are definition, example, non-example and sentence.